A person able to create Claude Managed Agents sessions gets only narrow trust in the claude-quickstarts OpenShell design: picking from the operator's listed environments and agents, and nothing further. Inside the sandbox there is no trust at all, whether for the agent, the material it reads or any process running there. This is the untrusted side of the threat model written for openshell-policy in anthropics/claude-quickstarts.